The TCP keep-alive socket option is something the Anthropic SDK sets on its own. Developers who build a direct Claude API integration can set a TCP socket keep-alive themselves. On some networks, doing so can reduce the impact of idle connection timeouts, in which a network drops a connection that has been idle for a variable period and the request fails or times out without a response from Anthropic.